**Does Ruby get the same coverage as Python in the Claude API skill?**

*Rails developer, used to being an afterthought. I want help with the tool runner and maybe Managed Agents.*

Ruby's row matches Python's. In the `claude-api` skill, which equips Claude with reference material for the Claude API, seven SDK languages have identical coverage: Python, TypeScript, C#, Go, Java, PHP and Ruby. Each gets the Messages API SDK, the tool runner, and Claude Managed Agents, the Anthropic-hosted surface for server-managed stateful agents. The tool runner and Managed Agents are both in beta.

The eighth entry, cURL, is the only one that differs. It covers the Messages API and Managed Agents (beta), and the tool runner doesn't apply to it.